**We have several services under the same SPIFFE path. Is it fine to use one wildcard rule for all of them to reach the Claude API?**

Only if every workload registered under that path should map to the same Anthropic service account. In Workload Identity Federation, a federation rule's `subject_prefix` is matched against the workload's SPIFFE ID, and it should be as specific as the workload allows.

An exact value such as `spiffe://prod.example.com/ns/inference/sa/worker` names a single identity. The wildcard `spiffe://prod.example.com/ns/inference/*` covers everything registered under that path. Before loosening the rule, check what is registered there. If some of those workloads should not act as the rule's target service account, keep the narrower value.